REVIEW.md, the review instruction file of anthropics/anthropic-sdk-java, treats two kinds of code comment as Important findings. The first is a comment that restates the code. The second is a comment that runs past three lines on a symbol that is not public. The three-line limit is stated only for non-public symbols, while the rule against restating code carries no such condition.